Consensus, macroeconomic and company fundamentals data map to three tools sharing a `qa_` prefix in one Claude marketplace listing: `qa_ibes_consensus`, `qa_macroeconomic` and `qa_company_fundamentals`. Headlines map to `insight_headlines`, while historical pricing summaries map to `tscc_historical_pricing_summaries`. The five tools are listed under the LSEG Connector, whose name abbreviates London Stock Exchange Group.